Sisense MCP is a connector listed in the Claude marketplace. It connects Claude to an organization's Sisense analytics so that people can ask questions of governed company data in plain language. The answers are grounded in the data models that the organization's data team maintains. A user does not have to write in a query language or hunt through dashboards to get them.